Someone with an old or damaged picture in a MegaScenes library may want the damage fixed without changing who appears in it. The Claude marketplace lists a plugin for that job. By its listing's account, faded colors, stains, creases, tears and scratches are repaired, and the result remains the same photo, showing the same people. The plugin is called Photo Restoration.